**The Editor role on an artifact**

**Editor** is a role you can assign in the share dialog of a Claude Code artifact, a live page published to claude.ai, on Team and Enterprise plans. Add the person in the dialog and select **Editor**. That person can then publish new versions by giving Claude the artifact's URL or attaching it from the `/artifacts` command. Claude pulls the current content and republishes it with the editor's changes, and each update shows live for everyone who has the page open.